**Which backend languages does the SumUp plugin for Claude have docs for? We're a Go shop with one old PHP service.**

Both of your languages are covered. The reference documentation bundled with the SumUp plugin for Claude includes SumUp's server SDKs for Node.js, Python, Go, Java, PHP, Rust and .NET. That makes seven server SDKs in the plugin's marketplace listing, and they count among the 18 integration types that the plugin documents. To get started, ask Claude to help build the integration. One example prompt in the listing is "Add SumUp payment processing to my Node.js backend", and Node.js is one of the seven, alongside Go and PHP.